A poetry-workshop app has a flagged exchange, and its developer wants the exact words: what the writer typed and what came back. A teammate suggests that read-only access should be plenty.

It isn't. In Claude Models on Google Cloud (Anthropic managed), the prompts and responses of flagged messages are read through the Safety Cases API:

```
GET /v1/compliance/review/items/{id}
```

The IAM permission for this route is `complianceReviewItems.get`. Although it is a `get` permission, neither `roles/claude.viewer` nor `roles/claude.user` includes it. Among the predefined roles it comes only with `roles/claude.admin`, and a caller without it receives HTTP 403.

Its scope is wide. The permission applies to every workspace in the organization, so whoever holds it can read flagged prompts and responses from the company's other apps too. Google Cloud records the route in Data Access logs, which are off by default.